**I'm new to the Claude API and copied a TypeScript prompt caching snippet from an older tutorial. It crashes with `TypeError: Cannot read properties of undefined (reading 'messages')`. Did I set something up wrong?**

The snippet itself is the likely cause. With prompt caching (reusing an already-processed prompt prefix to cut cost and latency), this error typically appears when you use an outdated code example or have upgraded your SDK. Older examples call the feature through a beta prefix:

```typescript
client.beta.promptCaching.messages.create(/* ... */);
```

Prompt caching is available on `client.messages` in the TypeScript SDK, with no beta prefix, so change the call to:

```typescript
client.messages.create(/* ... */);
```

To enable caching on that Messages API request, include `cache_control` at the top level or on individual content blocks.